**Which forms suit co-browsing assistance**

Complex checkout flows, B2B order forms, subscription sign-ups and custom product configurators make up the e-commerce cases for live form help. In healthcare the cases are patient intake forms, insurance enrollment, medical history questionnaires and telehealth registration. Loan applications, account opening forms, investment questionnaires and insurance claims cover financial services. These twelve scenarios across three sectors are the targets named by Form Completion Assistant with Co-Browsing, a guide in the partner-built Zoom plugin of Anthropic's knowledge-work-plugins repository.